**Q: Is `created_at` on a Connector Request Block the date the connector was first blocked? One of ours jumped to today's date, but re-running my script never changes it.**

Despite the name, `created_at` records when the block was last set, as an RFC 3339 datetime string. A Connector Request Block stops members from asking for one directory connector in claude.ai, and how you set it again matters.

Setting a block through Claude's beta Connectors API (Claude Enterprise only) when one is already present leaves `created_at` alone, which is why your script has no effect. An owner who declines the connector with a block again in claude.ai does move it. That would account for the jump you saw.